Suppose one turn holds a `left_click`, then a `type`, plus a call to a tool outside the computer toolset, and the click fails or is refused. The `type` action is not executed, while the unrelated tool call goes ahead. That is how the Anthropic Python SDK's beta tool runner, `Anthropic().beta.messages.tool_runner(...)`, treats the desktop tools of `computer_toolset_20260801`: they run in sequence up to the first failure or refusal, and non-computer tools are unaffected by it.